One tool, one user message, one call and one result make up the smallest tool-using program on the Claude API. Realistic work asks for more: the agent may need both a listing tool and a creation tool, a response may request several calls at once, and a calendar may refuse an event. Coping with those three situations (multiple tools, parallel tool calls and tool errors) is what makes an agent production-shaped in Anthropic's "Build a tool-using agent" tutorial.